An acquisitions associate has only a street address for an office building that her team is discussing. She wants to identify the building in a market dataset, and then pull a wider group of similar assets in the same region.

Both steps fall within the data layer of TreppMCP, Trepp's connector on the Claude marketplace. That layer covers commercial properties, loans, CMBS deals and bonds. It lets a user resolve a property by address, which handles her first step. It also lets a user screen populations, meaning filter a large group of records, by geography, property type, performance, vintage or deal structure. For her second step, the associate would screen by geography and property type, and she could narrow further by performance or vintage.